A route in a Claude Enterprise MCP tunnel pairs a name of your choosing with the internal URL of one Model Context Protocol (MCP) server. That URL may use HTTP or HTTPS. The choice affects encryption, because the tunnel's TLS protects a request from Anthropic as far as the proxy, `mcp-proxy`. With an `http://` target, the remaining hop from proxy to server is unencrypted.